**Q: I'd rather not be on the very newest Claude Code builds. Is there a stable track, and do I need an admin to switch to it?**

There is a stable release channel, and the key for it isn't limited to admins. The `autoUpdatesChannel` setting lets Claude Code follow the stable release channel instead of latest.

The key's scope is `Any file`, so you can add it to user settings at `~/.claude/settings.json`, project settings at `.claude/settings.json`, or local settings at `.claude/settings.local.json`. An organization that prefers the stable channel can also put `autoUpdatesChannel` in the managed settings it deploys.